**Q: I started "Introduction to Evals" on Claude Academy and can't find the download link for Meridian's eval script. Where is it?**

There isn't one, because the course has no script to download. The hands-on work takes a different form. In three of the four main lessons, you look at material from Meridian, the fictional engineering consultancy used as the example, and find the line of its code, prompt, or workflow file that does each job. Afterwards you build your own eval, meaning a test on your own cases that gives you a number to decide from, the same way Meridian built its own. Expect to read Meridian's files within the lessons and then create your version.